**The `kind` argument of `$.telemetry.mark` in Claude Code**

`$.telemetry.mark`, served by Claude Code's built-in `telemetry` mod, marks one use of a feature and takes a `kind` with one of three values: `ok`, `sad` or `bad`.

```ts
$.telemetry.mark({ feature, kind, reason?, props? })
```

Whether `reason` may appear depends on the kind. With `sad` or `bad` it is required, and with `ok` it is refused.